`inference.headers` is where you distinguish self-hosted Claude Managed Agents deployments that send model calls through a model gateway. Give each deployment its own value for a header such as `x-tenant-id` under that setting, so the deployments can be told apart. A secret manager calls for separation as well: if your deployments use one, keep each deployment's secrets apart there.